An error thrown when a Zoom App calls an SDK method can come from that method never having been declared. In the Zoom Apps SDK (`@zoom/appssdk`), an API that was left out at initialization is unavailable, and event listeners are held to the same requirement. The declaration happens in the `capabilities` array passed to `config()`, as the Zoom plugin's zoom-apps-sdk skill warns. With the call below, `shareApp()` is available but `openUrl({ url })` would throw.

```javascript
await zoomSdk.config({
  capabilities: ['getMeetingContext', 'shareApp'],
  version: '0.16'
});
```